**To keep a cached Claude prompt around for an hour in Ruby, do I swap `"ephemeral"` for some other cache type?**

No, the type stays `"ephemeral"`. The lifetime of a prompt cache entry, its TTL (time to live), goes in a separate key next to the type. In the Anthropic Ruby SDK, a 1-hour TTL is written `cache_control: { type: "ephemeral", ttl: "1h" }`, with the string `"1h"` as the value. On a system prompt, that hash belongs on the last block of the `system_:` array:

```ruby
system_: [
  {
    type: "text",
    text: long_system_prompt,
    cache_control: { type: "ephemeral", ttl: "1h" }
  }
]
```

The rest of the `client.messages.create` call is unchanged.